Suppose an administrator mistypes an address, or picks `user` when `managed` was intended, while inviting someone to a Claude Enterprise organization with the Admin API. The fix is to replace the invitation: withdraw it, then send another through `POST /v1/organizations/invites`. Timing matters, because an invite that reads `accepted` or `expired` can no longer be withdrawn. The one status that permits withdrawal is `pending`.